**Q: I've run sales teams for years, and half the real story of a deal never makes it into Salesforce. If Claude is already connected to our CRM, is there a point in adding anything else?**

There is, for the reason you describe. A CRM captures structured data such as deal size, stage and close date. The informal thinking and notes tend to sit in sources like email or Slack. Connect those tools as well, and Claude can find and synthesize both kinds of intelligence, structured and unstructured, when it prepares you for a sales conversation. The CRM connection remains the required piece for searching opportunities, while email and Slack add context around those records.